Your prompt's own Markdown is a possible source of Markdown in Claude's replies. With current Claude models, including Claude 4.6 and later models and Claude Haiku 4.5, the way a prompt is formatted might influence the way the response is formatted. Stripping Markdown from the prompt can reduce how much of it appears in the output. The effect is a possibility rather than a guarantee, and explicit formatting guidance gives more control.